Questions about how to define tables, set up computed columns, build embedding indexes, write user-defined functions (UDFs), create tool-calling agents, or connect AI providers all come up when building multimodal applications on Pixeltable's declarative table framework. Guidance on each of these topics is what the Pixeltable plugin in the Claude marketplace on claude.com provides.